**A forecast button that should always trigger the same function**

Clicking "Show weather" in an app leaves nothing for Claude to decide about which tool to use: the call has to be `get_weather`. On a model that accepts forced calls, such as Claude Haiku 5.5 (`claude-haiku-5-5`), the Messages API request can require exactly that tool by sending `{"tool_choice": {"type": "tool", "name": "get_weather"}}`. This is the `tool` type of `tool_choice`. It is unavailable when manual extended thinking is on, and models that reject forced calls, for example Claude Sonnet 5.6, return a 400 error for it.